Code sessions in Claude Desktop gained a startup check in v20.24353.0, released 2027-01-05. A session no longer started when a settings file that turns the sandbox on contained a mistake that could hide the sandbox's limits, for example a missing comma. A notice names the file at fault, and correcting that file is the fix.